When an agent hands an Agent Skill script a value that could be read in more than one way, guessing is the wrong response. The script should refuse the value and explain the problem in a clear error. Where possible, the author should also define a fixed list of allowed values, an enum or closed set, such as `development`, `staging` and `production` for an `--env` flag. These two habits are called input constraints.